**Q: I'm bored with the stock look of Claude Code. Can I make my own theme, and maybe share it with my team?**

Custom themes came with Claude Code 2.1.118 (April 23, 2026), which provided three routes:

- Use the `/theme` command to create named custom themes and switch between them.
- Hand-edit the JSON files in `~/.claude/themes/`.
- Ship themes in a plugin by including a `themes/` directory.

For personal use, `/theme` or direct JSON editing is enough. For sharing, the plugin route fits, because the themes travel in the plugin's `themes/` directory. All three options require version 2.1.118 or later.